**Instructions inside `tool_result` content**

Instructions embedded in `tool_result` content, the part of a Claude API request that returns a tool's output, may not be followed. Claude is trained to treat instructions found in tool results as potentially untrusted third-party content. An application that writes its own directions there therefore risks a refusal: Claude may decline to act on the tool result even though the developer authored the text. Moving the directions out, and leaving only data in the result, addresses the problem.